Step 5, the effort re-sample that ends an eval-driven cost-reduction search for a Claude app, has a defined size, data set and position. Effort is sampled again around the chosen point at n>=3. Held-out cases are used if any exist. The step follows the prompt climb, the rounds of eval-guided prompt edits on a fixed model. If the Step 4 re-probe, a one-cell test of a cheaper model or effort setting, promoted that cheaper cell, the re-sample waits for the promotion as well.